Measurable time savings, pull from other teams, and champions who build and schedule custom skills are what a financial firm can expect to see during a Claude pilot, according to Anthropic. The actions paired with that phase include showing wins to adjacent teams and meeting pilot teams every week. Those weekly meetings catch edge cases early enough to change course ahead of a broader rollout. Both actions appear in the Claude adoption roadmap of "Claude for the financial industry."